`is not accepted by Claude Desktop` ends two warnings from Claude Code's `claude plugin validate`: `Marketplace name "<name>" is not accepted by Claude Desktop` and `Plugin name "<name>" is not accepted by Claude Desktop`. Either one asks for a rename. An acceptable name has at most 128 characters, uses only letters, digits, `.`, `_`, and `-`, and begins with a letter or digit.